Giving an agent a job, running your own tools for it, and noticing that it has finished were all handled by loop code on the Messages API. In Claude Managed Agents (beta), each of these maps to an event type. Assigning the job means sending a `user.message` event. A custom tool gets executed by your client at the moment an `agent.custom_tool_use` event shows up. The sign that no work remains for the agent is `session.status_idle`.